Three inputs decide who must approve a vendor agreement: contract dollar value, any critical issues, and automatic-escalation triggers (unlimited liability and IP assignment are examples). They are checked against the escalation matrix in `~/.claude/plugins/config/claude-for-legal/commercial-legal/CLAUDE.md`, and the result fills a template containing these lines:

```markdown
- [ ] **[Name/role]** approval — [reason]
- [ ] **Business owner sign-off** on [specific commercial term they should weigh in on]

**Recommended next step:** [Send redlines to counterparty | Escalate to GC before
responding | Get business input on commercial term X before legal responds]
```

This "Approval routing" output is Step 5 of the vendor-agreement-review skill in Anthropic's claude-for-legal repository.